Claude Code's built-in guard, the policy mod `sec-default@builtin`, passes over certain hooks registered by a user's mod (a plugin that runs code inside Claude Code). By default, when the guard loads, these hooks don't run:

- `classic.<Event>`, such as `classic.Stop`: a settings hook event
- `prompt.compose`: the system prompt's list of sections
- `prompt.section`: one section of the system prompt
- `prompt.context`: the context sent with a conversation's first message
- `prompt.attachment`: a message Claude Code adds for Claude, such as a reminder